A founder of a health software startup is tired of using one tool for research, another for design and a third for security checks, and he wonders why a larger peer settled on a single vendor. League CEO and Co-founder Dan Galperin answered that in Anthropic's customer Q&A with League, a company that builds software for health plans and providers. He said League chose Claude because what Anthropic has built covers the whole arc of work in healthcare tech: "research, brainstorming, execution, validation, design, security, and more, all in one place, end to end." It is also connected, using MCP, to the dozens of other tools League already uses every day. On the effect, Galperin said League's engineers and everyone else spend their time on harder problems now "because we trust Claude with the execution."